**Converting a Claude Code custom command to a skill**

Converting a custom command to a skill is how you add supporting files, such as scripts, to it in Claude Code. A skill is a `SKILL.md` file inside its own folder. For a deploy command, the move looks like this:

```text
from: .claude/commands/deploy.md
to:   .claude/skills/deploy/SKILL.md
```

The folder name becomes the command, so after the move you still type `/deploy`.